**Q: I'm naming my first product and I'm new to all of this. If I add Haloo to Claude, can it help past the search itself, like if my name turns out to be a problem?**

It can. With Haloo Trademark Clearance from the Claude marketplace, there are three kinds of request you can make of Claude. You can ask it to run a clearance search for a new brand name, which checks for conflicting trademarks. If conflicts are found, you can ask Claude to suggest alternative name options. You can also ask it to draft a trademark application with the best filing strategy given the search results. So the help extends from checking a name to finding a replacement and preparing a draft filing.